`AsyncAnthropicBedrock()` or `AnthropicBedrock()` written without `aws_region=` can stay unchanged on `anthropic` Python SDK 1.x as long as the deployment demonstrably supplies a region. Places to check are env files, Dockerfiles, deployment manifests and AWS profile config. Where none provides one, the call needs `aws_region=` or the `AWS_REGION` variable, because 1.x raises `ValueError` otherwise.

```python
# Correct only if the old implicit default was the region really in use
client = AnthropicBedrock(aws_region="us-east-1")
```